A developer who published an MCP server to the open MCP Registry (`https://registry.modelcontextprotocol.io`) or added it to the `modelcontextprotocol/servers` GitHub repository won't find it in Claude as a result. Those two destinations are separate from the catalog that Claude uses for in-product discovery, and publishing to them doesn't put the server in front of Claude users. The catalog that controls whether people can browse, search for or be recommended a connector in Claude is the Anthropic Directory, which operates independently of both.